**Finding the cause when every turn fails**

A developer working on a bookkeeping assistant for freelancers sends message after message to his agent, and each turn fails. The readiness check of his self-hosted Claude Managed Agents server keeps answering `degraded`.

He first rules out one known cause in the Docker Compose stack. Running `docker compose up` in a terminal where `ANTHROPIC_BASE_URL` is `http://127.0.0.1:8400` makes the server call itself instead of the Claude API. He started the stack from a terminal without that variable, so the problem is elsewhere.

In that case, the server log shows what failed. The server's Compose service is `cma-server`, and he reads its log with:

```bash
docker compose logs -f cma-server
```

The stack's other parts have separate logs: `docker compose logs sandbox` covers the workers, and `docker compose logs migrate` covers the container that creates the database tables.